**What to look for after an eval score rises**

Once a change to a Claude-powered app lifts its eval score, find the behavior responsible. Did the mechanism being tuned engage at a different rate? Can particular flips be pointed to in the traces? When neither kind of evidence turns up, noise or a measurement artifact explains the result just as plausibly as true progress. Building further rounds on such a result is the failure called climbing on a gain you can't explain.